**`pluginConfigs` in Claude Code settings**

`pluginConfigs` is the Claude Code settings key that holds the non-sensitive answers you give in a plugin's `userConfig` configuration dialog. Entries are keyed by plugin ID, so each plugin's answers sit under its own name. You don't need to edit the key by hand: when you fill in the dialog, Claude Code writes the values to your user settings file, `~/.claude/settings.json`. Sensitive options are not part of this key, because Claude Code stores them separately.